Drafting an email to Anthropic, the technical lead of a car-dealership lead-response tool wonders whom to address and what to say at the top. The tool runs Claude on Google Cloud's Agent Platform, and the team wants encrypted copies of prompts and responses in its own Cloud Storage buckets. Months ago, someone turned on data retention for one Claude model in a staging project.

The feature is Enterprise Frontier Safeguards (EFS), in beta. Both access and the setup guide come from the customer's Anthropic account team; a company with no account team contacts the Anthropic sales team at https://claude.com/contact-sales. The staging setting belongs at the start of the message. If data retention or data sharing is on for any Claude model in the customer's projects, Anthropic must be told that first.